`pcm_44100` is the audio format that the ElevenLabs <> Claude cookbook, in Anthropic's claude-cookbooks repository, gives as the replacement for MP3 in its voice assistant script. Audio popping is expected behavior with MP3 on the ElevenLabs free tier. Eliminating it entirely takes an upgrade to a paid ElevenLabs tier and a change to the script so that it uses `pcm_44100`. The cookbook says PCM provides cleaner streaming without decoding issues.